**Two checks against hijacked agents in Claude Code**

An attacker using prompt injection wants the agent to stray from what its user instructed. Anthropic's response in Claude Code looks at both what comes in and what goes out: the results returned by tools are scanned by probes for instructions that may be malicious, and the agent's actions are checked for alignment with the user's intent. Anthropic calls this defense-in-depth. It is in effect when a session runs in auto mode, where a classifier reviews each tool call rather than prompting the user.